**Can't my MCP tool just `return {"error": "..."}` when something fails? Claude still sees the text, right?**

Claude does get the text, but the failure looks like a successful answer. Each tool result includes a field called `isError`, which is true when the tool failed, and returning an error message doesn't set it to true. In version 2 of the MCP Python SDK, raise a `ToolError` for each problem the tool can run into. That sets `isError` to true and sends your message:

```python
from mcp.server.mcpserver.exceptions import ToolError

if response.status_code == 404:  # no room has this ID
    raise ToolError(
        f"No room has the ID {room_id}. "
        "Call find_available_rooms to look up the room's ID."
    )
```

Raising `ValueError` has the opposite gap: it sets `isError` but doesn't send your message.